**Q: Writing input validation for a form that creates Claude OpenTelemetry destinations. Which size limits apply to the URL and headers?**

A destination, which holds the OTLP endpoint and credentials that the Claude API uses to export spans, has these limits:

| Item | Maximum |
| --- | --- |
| Endpoint URL | 2,048 characters |
| Number of request headers | 20 |
| One header name | 128 bytes |
| One header value | 4,096 bytes |
| All header names and values together | 16,384 bytes |

Watch the units: the URL is measured in characters, while headers are measured in bytes. Validate the combined total separately, and count names as well as values. Four values of 4,096 bytes each pass the per-value check, but with their names added they exceed 16,384 bytes.